**`asyncio.to_thread` in Python Claude Agent SDK hooks**

`asyncio.to_thread` runs a blocking function in a thread, and Python hook callbacks in the Claude Agent SDK use it so a synchronous HTTP call doesn't block the event loop. Put the blocking call, such as `urllib.request.urlopen`, in a plain helper function (here `_send_webhook`), await it through `asyncio.to_thread`, and surround the await with `try`/`except Exception` so that failures are logged and not raised.

```python
import asyncio


async def webhook_notifier(input_data, tool_use_id, context):
    try:
        await asyncio.to_thread(_send_webhook, input_data["tool_name"])
    except Exception as e:
        print(f"Webhook request failed: {e}")
    return {}
```